An engineer at a community foundation is sketching a pipeline that scouts for promising people online, and he worries about weak material reaching reviewers. Brian Impact Foundation's BEES platform (Benevolence Enhancing Expert System) shows one order of steps, as Anthropic's case study describes it. BEES first gathers diverse types of data related to social problems and innovation from the open web. It sends that raw data to Claude, which extracts potential candidate information, summarizes the contents, and analyzes the quality, structure and type of the data. Then a filter applies: Claude uses information that meets a certain quality threshold and organizes it according to the criteria the foundation uses to assess applicants.